**Turning a document into markdown with one command**

Converting a document to well-structured markdown, with headers and lists in place, takes only a short command in the example from Claude Academy's Introduction to Model Context Protocol course. Typing `/` lists the commands on offer; the user picks one and names the document by ID. Behind it sits an instruction template from the Model Context Protocol (MCP) server, which Claude uses to read and rewrite the document. That MCP prompt is named `format`, invoked as `/format doc_id`.